**Questions and answers on the Signeasy plugin for Claude**

*What is it, and where is it listed?*
Signeasy is a plugin for tracking contract status, activity and signers. Its page in the Claude marketplace is claude.com/marketplace/plugins/signeasy.

*How does a user interact with it?*
The user writes in natural language. Contract status, recent activity and signer progress can all be checked that way.

*Which tools deal with contracts?*
Five have the word in their names. Three use the plural: `signeasy_query_contracts`, `signeasy_count_contracts` and `signeasy_aggregate_contracts`. Two use the singular: `signeasy_get_contract_details` and `signeasy_get_contract_field_values`. The plugin also includes `signeasy_get_repository_filters`.

*Does it go beyond checking status?*
Its tool list includes three names about signature requests. Two are for creation, `signeasy_create_signature_request` and its preview counterpart `signeasy_create_signature_request_preview`, and one is for cancellation, `signeasy_cancel_request`.

*Are there tools for the account itself?*
There are two, `signeasy_get_account_info` and `signeasy_get_account_summary`. Workspaces have a single tool of their own, `signeasy_list_workspaces`.

*Is there a tool named `signeasy_list_contracts`?*
No tool of that name appears in the plugin's list. The contract tools use the verbs "query", "count", "aggregate" and "get" instead.